**Suppose a call for a browser action I switched off still arrives. Does my driver method run and then get its result thrown away?**

No, your method never runs. With the beta browser toolset in Anthropic's Python and TypeScript SDKs, a call to a disabled member (one browser action, such as `navigate`) is refused by the SDK ahead of any driver code.

```python
browser = MyBrowser(backend, configs={"navigate": {"enabled": False}})
```

In this Python example, `MyBrowser` is your subclass of `BetaAbstractBrowserToolset20260801`, the driver that operates the browser. Even if that class implements `navigate`, a `navigate` call stops at the SDK and doesn't reach the implementation, so the driver performs no navigation for that call.